# Case Review: Carvana's Wholesale Platform Team Tests Claude Tag

**The team.** The wholesale platform team at Carvana, the online car retailer, had passed on the company's internally built Slack bots. It doubted how long they would be supported and suspected another migration might be close behind. According to Anthropic's case study, this team then gave Claude Tag, Anthropic's hosted AI for Slack channels, its hardest test.

**The setup.** For two weeks Claude Tag sat in the team's intake and alert channels. Its access was read-only and matched the resources an on-call engineer would typically consult, including work tickets, build history, and code.

**The findings.** Across five cases, the case study says, Claude Tag traced the initial report to its underlying cause and identified the relevant code rather than restating the symptom. The work included the following:

- It found that an intermittent reporting gap originated in a downstream service, not in the system first suspected.
- It scoped a feature request down to a precise set of changes.
- It caught a design trap the requester had missed.
- It triaged a build failure, then walked back its own first conclusion when a retry proved it wrong.
- Told that an infrastructure outage was the likely cause of one alert, it stood down, checked that nothing bad had slipped through, and flagged the follow-up for once the outage cleared.

Each case ended with a ticket filed, a pull request offered, or a fix deliberately not made.

**Production use.** The team came to rely on Claude Tag. To find a vehicle's status, Claude Tag runs the VIN through Carvana's data warehouse and traces where the vehicle is in the process and what state it is in. Carvana reaches that warehouse through one connection, with separate scoped identities giving each team its own slice.